`external_user_details.entity_type` tells the Claude API what kind of entity a user profile represents. A user profile is the record of someone a platform serves through the API, and this optional field classifies that party with one of four values: `individual`, `business`, `non_profit` or `government`.

```json
{ "external_user_details": { "entity_type": "business" } }
```